**Q: Which Anthropic headers for archiving a memory store on Bedrock? Required or not?**

Two, and both are optional. The beta Archive a Memory Store endpoint for Claude Managed Agents on Amazon Bedrock accepts `anthropic-version`, which is a string, and `anthropic-beta`, which is an array of AnthropicBeta values. The example request for `POST /anthropic/v1/memory_stores/{memory_store_id}/archive` sends them with these values:

```
anthropic-version: 2026-10-21
anthropic-beta: managed-agents-2026-04-01
```

In curl, those become `-H 'anthropic-version: 2026-10-21'` and `-H 'anthropic-beta: managed-agents-2026-04-01'`. They are separate from authentication, which the example handles with AWS SigV4 signing and an `x-amz-security-token` header. Archiving the store is permanent.